**In code review I spotted `redirect::Policy::none()` in our Rust token setup for Claude. Safe to delete?**

Keep it. That line stops the HTTP client from following redirects, so the OAuth client secret isn't sent on to another address. The pattern comes from the access token example for the Anthropic Rust SDK (in beta), which adds two crates with `cargo add anyhow oauth2` and prepares an OAuth client plus a `reqwest` client:

```rust
let token_url = TokenUrl::new("https://auth.example.com/oauth/token".into())?;
let oauth = BasicClient::new(ClientId::new("my-client-id".into()))
    .set_client_secret(ClientSecret::new("my-client-secret".into()))
    .set_token_uri(token_url);
let http = reqwest::Client::builder()
    .redirect(redirect::Policy::none())
    .build()?;
```

The async function passed to the client builder's `credentials()` then calls `oauth.exchange_client_credentials()` followed by `.request_async(&http)` to fetch the access token that the Claude client sends.